`invite_id` is the single path parameter of the Claude API's Get Invite endpoint. Its type is string, and its value is the ID of the organization invite to retrieve. The value takes the place of `{invite_id}` in `GET /v1/organizations/invites/{invite_id}`. For an invite whose ID is `invite_015gWxCN9Hfg2QhZwTK7Mdeu`, the request line becomes:

```
GET /v1/organizations/invites/invite_015gWxCN9Hfg2QhZwTK7Mdeu
```